A single request from a HIPAA-enabled organization to the Claude API can hold two kinds of data with different safeguards. The prompt and the response get the protections for protected health information (PHI). A JSON schema can take another path, in which it is compiled into a grammar and cached apart from the messages without equal PHI protection. This happens with structured outputs and with tools marked `strict: true`, so the schemas written for them must contain no PHI.